A `hostPath` volume connects the spiffe-helper sidecar to the SWA Agent when a Kubernetes pod uses Idira Secure Workload Access (SWA) to call the Claude API. Mount `/tmp/swa-agent/public` at the same path in the sidecar. Choose this directory instead of the socket file inside it, `api.sock`, so that the mount keeps working when the SWA Agent restarts.